`Anthropic.MessageParam` describes one entry of conversation history in the Claude TypeScript SDK: an object with a `role` and `content`. An array of them, typed `Anthropic.MessageParam[]`, holds a multi-turn exchange and is passed as `messages` to `client.messages.create`. Below, the final question refers back to the first message, and the earlier assistant reply is included between the two user entries.

```typescript
const messages: Anthropic.MessageParam[] = [
  { role: "user", content: "My name is Alice." },
  { role: "assistant", content: "Hello Alice! Nice to meet you." },
  { role: "user", content: "What's my name?" },
];

const response = await client.messages.create({
  model: "claude-opus-5-6",
  max_tokens: 16000,
  messages,
});
```